404 Not Found, on a path that has been checked three times. A solar installer's developer copied a working Compliance API request, changed the URL to `/v1/organizations/connector_requests` to see which connectors employees want, and kept the same headers.

The copied request lacks a header. The Connectors API, a beta part of the Admin API for Claude Enterprise organizations, answers 404 Not Found unless every request carries `anthropic-beta: ce-connectors-2026-09-16`. It isn't available to organizations with HIPAA readiness enabled.

```bash
curl --fail-with-body -sS \
  "https://api.anthropic.com/v1/organizations/connector_requests?organization_id=91012d09-e48b-438e-a489-1bebfd8fa6f9" \
  -H "x-api-key: $ANTHROPIC_COMPLIANCE_ACCESS_KEY" \
  -H "anthropic-version: 2026-10-21" \
  -H "anthropic-beta: ce-connectors-2026-09-16"
```

Here `organization_id` picks the organization as it does for Plugins API reads. It takes a linked organization's UUID or `org_`-prefixed ID. Without it, a Compliance Access Key covering the parent organization reads the linked organization it was created in. The key needs `read:compliance_org_data`, with the Compliance API on.